Setting `"stream": true` when creating a Message switches the Claude Messages API to incremental delivery. The response then travels as server-sent events (SSE). Each event carries two matching labels: an SSE event name, such as `event: message_stop`, and a `type` field inside its JSON data that holds the same name.

```sse
event: content_block_delta
data: {"type": "content_block_delta","index": 0,"delta": {"type": "text_delta", "text": "ello frien"}}
```